**Our platform team has collected Claude Code telemetry in our own OpenTelemetry collector for a while. We're rolling out the Claude apps gateway now. How do we keep the data flowing?**

Pick one of two routes. You can add your collector as a `forward_to` destination under the gateway's `telemetry.forward_to` setting, and the gateway will relay exports to it. Or you can name the collector as the endpoint in a gateway policy, which skips the relay.

One of these is needed because sessions signed in through `/login` otherwise send their OTLP/HTTP exports to the gateway instead of a locally set `OTEL_EXPORTER_OTLP_ENDPOINT`, and the gateway discards any signal that has no destination.